Mei leads a mobile team and reads review comments on GitHub every morning. In one automated review, the references to specific lines of code don't display properly.

The comment came from the Code Review Plugin in Anthropic's claude-plugins-official repository, whose `/code-review` command links each finding to the code it concerns. According to the plugin's README, those links must follow one exact format to render correctly in GitHub:

```
https://github.com/owner/repo/blob/[full-sha]/path/file.ext#L[start]-L[end]
```

Mei can check a broken link against three rules. The SHA, which identifies the commit, has to be the full one and not an abbreviated form. The lines have to be marked with the `#L` notation, as in `#L67-L72`. Finally, the link has to include a line range with at least 1 line of context.